**Can a playground built with the claude-plugins-official playground skill pull a charting library from a CDN?**

The skill rules that out. Every playground, the interactive explorer that the skill has Claude build, must be a single HTML file with all CSS and JavaScript inlined and no external dependencies. Anthropic's playground skill, part of the playground plugin in the claude-plugins-official repository, counts external dependencies among its common mistakes to avoid and gives the reason bluntly: "if CDN is down, playground is dead". A playground that loads code from a CDN stops working whenever that CDN is unavailable, so the styles and scripts go inside the one HTML file.